A mid-conversation `role: "system"` message in the Claude API, which is an operator instruction inside `messages` on models that support it, normally comes after a user message. One exception exists: it may come after an `assistant` message when that assistant message ends in server-tool use. After any other assistant message it is not allowed. A second rule covers what comes next. The system message has to be the final entry in `messages`, or the entry after it has to be an `assistant` turn.